Self-hosted Claude Managed Agents is available by request. An organization that wants to run its own deployment asks for access by contacting its Anthropic account team. Someone who belongs to a Claude Console organization that already has access can sign in to the Claude Console at https://platform.claude.com and switch to that organization.